To join or start a Zoom meeting from a React Native app that embeds the Meeting SDK, a developer gathers several credentials. The app needs its Client ID and Secret, the backend must produce a Meeting SDK signature/JWT, and the meeting is identified by `meetingNumber` and a password. Host start flows add a ZAK where one is needed. The partner-built Zoom plugin for Claude records this list in its Meeting SDK React Native 5-Minute Preflight Runbook.